Raw data, webinars, AI companion, whiteboard, polling and Q&A are kept apart from the core meeting controls when the Zoom plugin for Claude (anthropics/knowledge-work-plugins on GitHub) maps Zoom's Electron Meeting SDK modules. The matching module names are `zoom_rawdata`, `zoom_meeting_webinar`, `zoom_meeting_ai_companion`, `zoom_meeting_whiteboard`, `zoom_meeting_polling` and `zoom_meeting_qa`. Five of them carry the `zoom_meeting_` prefix, while `zoom_rawdata` does not. The plugin's module map labels this set of six "Advanced/optional".